# Limits and safeguards in Claude Code 2.1.247 and 2.1.248

Claude Code, Anthropic's agentic coding tool for the terminal, gained safeguards in versions 2.1.247 and 2.1.248 that cover what a session may do, what text it displays and when it starts.

Restricted mode limits what a session may do. It arrived in 2.1.248 and is turned on with a flag or an environment variable:

```bash
claude --restricted
CLAUDE_CODE_RESTRICTED=1 claude
```

The mode has four effects. It removes `WebFetch` and the built-in tools that run commands or code, unless they are named in `--tools`. It keeps file tools inside the working directory. It refuses `bypassPermissions`. It also ignores user, project and local settings files.

Displayed text was the subject of two changes in 2.1.247. Plugin marketplace handling was hardened: names containing control or invisible characters are rejected, and marketplace-supplied text in the output of `/plugin` and `claude plugin` is escape-safe. Terminal hyperlinks in rendered markdown were changed too. A link renders as plain text when its target points at a network or automounter path, contains a control character, or leads with an invisible character.

Startup behavior changed in 2.1.247 for organization sign-in enforcement. If the administrator's managed settings cannot be read, Claude Code exits at start. The presence of host-supplied settings or per-user Windows registry settings does not prevent that exit.